# Code Review: `drop_block` in the Production Request Builder

**Pull request:** "Enable `drop_block` so we can measure lost reasoning on Claude Fable 5.2"

**Author's description.** Our Claude API agent trims old tool results between requests. Claude Fable 5.2 has preserved thinking, meaning that each `thinking` block's `signature` is checked against the conversation that produced it, so our trimming invalidates later blocks. I want to measure the cost before we fix anything. This change sets `drop_block` in the shared request builder that serves live users, so that mismatched blocks are dropped instead of failing the request.

**Reviewer comment 1: move the setting.** For this measurement, `drop_block` belongs in the eval runner's configuration and never in production code. Please revert the change to the shared builder and set it in the runner.

**Reviewer comment 2: leave the trimming logic alone in this run.** What you are building is Arm 2 of the three-arm protocol, the experiment that compares today's harness, today's harness with `drop_block`, and the fixed harness with `drop_block`. Arm 2 is the harness exactly as it stands plus that one setting. Fixes go into Arm 3.

**Reviewer comment 3: the runner discards the data we need.** It stores only the score. Record `input_transformations` for every response, then join those records to each conversation's eval score and token usage.

**Author's reply.** Why join them? A total of dropped blocks seems sufficient.

**Reviewer's answer.** A total says that reasoning was lost and says nothing about the consequence. With the join, we can separate the conversations that lost reasoning from the rest and see whether they scored worse or consumed more tokens, and by how much.